**Can I control access to any plugin with the installation settings endpoints?**

*New admin here. I assumed one set of calls covers every plugin in our Claude Enterprise org.*

They cover organization-owned plugins only. The Plugins API's installation settings decide who can use such a plugin. A member-owned plugin has shares instead, and these endpoints return `404` for it.

To set or remove a setting, you name a `{target}` in `/v1/organizations/plugins/{plugin_id}/installation_settings/{target}`. Two forms are valid: the literal `organization` for the organization-wide setting, and a group's ID, which starts with `rbac_group_`, for that group's setting. Any other value returns `400`. Look up group IDs with `GET /v1/organizations/rbac_groups`, which requires the `read:rbac_groups` scope. The Plugins API uses an Enterprise Admin API key.